Claude's fast mode trades premium pricing for speed, providing up to 2.5x higher output tokens per second. Its prices hold across the full context window, so a request with more than 200k input tokens pays the same fast mode rates as a short one. Fast mode cannot be combined with the Batch API, Claude's discounted service for asynchronous requests. It is priced for Claude Fable 5.2, Claude Mythos 5.2, Claude Opus 5.6, Claude Opus 5.5 and Claude Opus 5, with research preview status on Claude Opus 5.